Verifying formulas during construction of a valuation workbook is done by entering sample numbers as the work proceeds and by adding sum checks and balance checks wherever they apply. Three further habits accompany these: one section is finished before the next begins, similar calculations share a similar pattern, and unusual or complex formulas receive explanatory notes. Together the five make up the model-construction best practices of the `dcf-model` skill, the discounted cash flow (DCF) builder in the model-builder plugin of Anthropic's financial-services GitHub repository.